**We want customers to join Zoom meetings right on our website. I assumed Zoom hosts the interface and handles signatures for us, so we'd have nothing to run on a server. Correct?**

No, both jobs fall to you. The Zoom Apps SDK skill (`zoom-apps-sdk`) in the partner-built Zoom plugin, from Anthropic's knowledge-work-plugins GitHub repository, names the Zoom Meeting SDK as the choice for embedding the Zoom meeting experience in your own app, outside the Zoom client. With the Meeting SDK, your website or desktop app hosts the meeting UI, and you handle signature generation server-side. The Zoom Apps SDK would not fit this plan, since it is for web apps that run inside the Zoom client.